# Troubleshooting: no `claude_plugin_downloaded` activity for a plugin a member uses

**Symptom.** A member has a working plugin, yet `GET /v1/compliance/activities` in the Compliance API returns no matching `claude_plugin_downloaded` entry for a fetch you expected to see.

**What the type covers.** It records the archive of the plugin version served to the member being downloaded for an install or update in Claude in the browser, the Claude desktop app, Claude Code, or a cloud session. There are two triggers. `user_action` means that the member explicitly installed, updated or downloaded the plugin. `first_delivery` means that the fetch created the member's install record, whether through a background sync of a plugin distributed to them or through their own first install. A member's own first install carries both records.

**Cause 1: the member enabled the plugin in Claude.** That act is already on the feed as `claude_plugin_enabled`, and the client's later background-sync delivery is not logged again. Its counterpart for switching a plugin off on one's own account is `claude_plugin_disabled`.

**Cause 2: it was a re-sync.** Re-syncs are not recorded.

**Cause 3: the files were only displayed.** A fetch that merely shows the plugin's files in the browser is not recorded.

**Cause 4: the plugin itself changed.** Check `claude_plugin_created`, `claude_plugin_updated`, `claude_plugin_replaced`, `claude_plugin_deleted` and `claude_plugin_version_created`. If members began receiving a different version, check `claude_plugin_served_version_updated`, which appears when an administrator or the owner picks a version, when a saved or synchronized version becomes the served one, or when an accepted library submission is published into the plugin.